The identity tokens issued inside Haruto's robotics lab carry a text field for the team and a number for the build tier. He wants Claude API access only for one team at tier 2 or above.

A Claude API federation rule handles the two fields differently. `match.claims` takes exact-match `{claim: value}` pairs against top-level claims, and only string-valued claims can be matched there. The number belongs in `match.condition`, a CEL expression of up to 4096 characters for logic that the structural fields can't express. Using his lab's own claim names:

```json
{
  "match": {
    "claims": {"team": "vision"},
    "condition": "claims.build_tier >= 2"
  }
}
```

The condition must evaluate to a boolean and may reference only the `claims` variable. Haruto cannot use `true` as a placeholder while testing, because a constant-true expression is rejected with 400.